**Q: Am I right that I can hand my own brief to the Clio plugin for Claude and have it check the cited authorities?**

Yes. Checking citations is one of the Clio plugin's listed capabilities: it verifies the authorities cited in a document that you supply. The check runs on your own document, so it is separate from the cited answers that Vincent, Clio's legal AI agent, returns when it researches a question for you. The plugin requires Clio Work, and the features and jurisdictions available to you depend on your plan.